Expect an MCP tunnel's server certificate to be good for 90 days when it was produced with default settings, whether by `setup init` or by `setup renew-cert`. In flag notation that period is `2160h`. A team that wants a shorter or longer validity period can pass a different duration to either command through `--cert-duration`. Both commands belong to the setup component for MCP tunnels, a research preview feature of Claude Platform.